**Q: Some of my overdue invoices exist only in my accounting ledger and were never created in Airwallex. Can invoice-chase still give those customers an Airwallex link to pay with?**

It can if you ask. For a ledger-only invoice, the invoice-chase skill in Anthropic's Small Business plugin lets the owner request an Airwallex pay link. Claude calls `create_payment_link` with `title`, `amount` and `currency`, and with `reference` and `metadata` set to the ledger invoice number. It passes no `shopper_email`. One condition governs the timing: the link is created inside the batch approval, the owner's explicit sign-off on a batch of reminders, and never on its own.